**During an eval run the model generated a plot halfway through the conversation. I assumed it belongs in the example's `attachments` in my hillclimb state. Right?**

It belongs on the turn instead. In the hillclimb state schema (v2), the format behind the eval report `report.html`, `Example.attachments` holds input artifacts, and those render above the first user turn. A `Turn`, meaning a single transcript entry, has its own `attachments` array for artifacts produced or consumed at that point, and they render below that turn's content. Use `Turn.attachments` for files the model wrote, generated plots and similar artifacts. Each item needs a `ref`; `kind` is inferred from `ref` when omitted.

```json
{
  "role": "assistant",
  "content": "Here is the chart.",
  "attachments": [{"kind": "image", "ref": "outputs/plot.png", "alt": "Revenue plot"}]
}
```